An environment worker for Claude Managed Agents self-hosted sandboxes (beta) is the process on your infrastructure that executes an agent's tool calls, and it can also serve custom tools that you supply. Those tools may come from an MCP server located inside your network. Wrapping such a server as custom tools lets you skip an MCP tunnel, the mechanism that controls how Anthropic reaches MCP servers in your network.